More content helps a stalled Claude-powered app in just one of five failure categories. The category can be spotted by reading: the model hunts around or offers a guess because the required fact was never available to it. If the fact exists in the artifact and simply went unreached, the failure is structural and needs reorganizing. When the fact is truly absent, the regular analyze -> apply -> run loop of `/claude-api hillclimb` keeps going, and the case is counted as an artifact gap.